How long a Claude Developer API key lasts is settled while you create it at `platform.claude.com/keys/api-keys`, with no edit possible afterward. Four preset lengths are offered (3 hours, 1 day, 7 days, 30 days), and a custom date and time covers other end dates. If you store the key in a secrets manager and handle rotation yourself, choose **Never**. The Claude Console withholds **Never** and caps the presets and custom dates when your organization has a maximum expiration policy. This setting is the key's expiration.